Partway through a certificate swap that never finished, an esports tournament organizer finds that nobody saved the earlier fingerprint, and a live machine may still be presenting the earlier certificate to Claude. The administrator is tempted to revoke whatever doesn't match.

The Claude Enterprise MCP tunnel check says to hold off. Three conditions are met: an extra certificate authority (CA) case applies (here an unfinished CA replacement), a running proxy might still serve that CA, and its fingerprint isn't on record. When all three are true, the Owner revokes no certificate on that tunnel and contacts the organization's Anthropic account team. Revoking a CA makes requests fail immediately on installs that still use it.

The pause covers certificates only. The Owner still goes through the tunnel's tokens and checks each one.